**Token file or token provider: choosing for an Idira SWA workload**

A workload that uses Idira Secure Workload Access (SWA) reaches the Claude API by exchanging its JWT-SVID, a short-lived JWT holding its SPIFFE ID, for an access token through Workload Identity Federation. The Anthropic SDK can get the JWT-SVID in two ways.

**The file route.** spiffe-helper keeps a current JWT-SVID in a file, and `ANTHROPIC_IDENTITY_TOKEN_FILE` tells the SDK where it is. Each time a new access token is needed, the SDK rereads that path.

**The provider route.** You give the SDK a token provider, which is a function that fetches the JWT-SVID from the SWA Agent. The token stays in memory, and the SDK invokes your function each time it needs a new access token.

Three questions settle the choice:

- *Does your language support it?* A provider depends on a third-party SPIFFE library and isn't available in every language. Where it's unavailable, use the file.
- *Which identity does your federation rule match?* With the file, SWA identifies spiffe-helper. With a provider, the rule has to match the SPIFFE ID of the workload itself, and the two IDs can differ. Check `subject_prefix` on the rule when you switch.
- *What must you protect?* A process that can read the token file can call the Claude API as your workload, so make the file readable only by that workload. The provider route has its own exposure: any process able to fetch the workload's JWT-SVID can act as the workload, so restrict which processes can reach the SWA Agent socket.